`state.sync(...)` is the only permitted route for creating cloud resources in the "Ship Your First Managed Agent" workshop on Claude Managed Agents. The workshop's CLAUDE.md pairs it with two helpers that Claude Code must use every time:

- `state.name(...)` in every `name=`
- `state.owner()` in every `metadata=`

The reason given is that a whole room of participants may share one API key, and this convention is what keeps each person's resources apart from everyone else's.